A company whose Claude organizations take part in Anthropic access programs should report those programs to its account team or to Anthropic support when seeking EFS, because certain programs are incompatible with it. Participation in the Cyber Verification Program isn't an obstacle, since the two can be used together. The offering with these compatibility rules is Enterprise Frontier Safeguards (EFS), which is in beta.